The inference provider of a self-hosted Claude Managed Agents server is the service that answers the server's model calls. By default it is the Claude API, and you can configure a different provider. The choice decides whether the server talks to Anthropic directly: a direct connection to Anthropic exists only when the Claude API is the provider.